**Q: Is there a sample in the Zoom plugin that bundles creating, rescheduling and cancelling meetings into one object?**

There is: the `MeetingManager` class in the partner-built Zoom plugin's meeting-lifecycle example, constructed with `new MeetingManager(accessToken)`. It has four lifecycle methods. `createScheduledMeeting` creates a meeting. `updateMeetingTime` changes only `start_time`. `getUpcomingMeetings` lists all meetings and keeps those whose `start_time` is later than now. `cancelMeeting` deletes with an option meant to send a cancellation email:

```javascript
await this.deleteMeeting(meetingId, {
  schedule_for_reminder: true  // Send cancellation email
});
```

The class's helpers (`createMeeting`, `updateMeeting`, `deleteMeeting`, `listAllMeetings`) are stubs to fill in from the example's standalone functions. Watch the key name when doing so: the standalone `deleteMeeting` reads `options.scheduleForReminder`, while `cancelMeeting` passes `schedule_for_reminder`.